**`interrupt_cancel_queued_v1`**

`interrupt_cancel_queued_v1` is a capability name in `SDKSystemMessage.capabilities`, the list of protocol behaviors on the TypeScript Agent SDK's init message. It signals that the `interrupt` control request honors `cancel_queued: true`. With that setting, the messages that the `SDKControlInterruptResponse` receipt would otherwise report under `still_queued` are cancelled, and the receipt lists them under `cancelled` instead. The capability requires Claude Code v2.1.219 or later.